**Letting Claude work with Google Drive or Microsoft 365 during a vendor review**

If a team wants Claude to use tools like Google Drive or Microsoft 365 while reviewing a vendor's risk, each tool has to be linked on its own. The person doing the setup decides on permissions and access. In Claude Cowork, the link for each tool is called a connector, and adding connectors is part of setting up a vendor risk review.